Schema derivation in the Claude Java SDK, absent any annotations, looks only at `public` fields and `public` getter methods. Non-`public` fields and getters are excluded from the structured outputs schema (the JSON schema that Claude's response follows). A `private` field still counts when a `public` getter exposes it, and the getter supplies the name:

```java
static class Sample {
    private String myValue;

    public String getMyValue() { return myValue; }
}
```

The derived schema has a property called `"myValue"`.